**Three things to check when an MCP value won't convert**

If an Anthropic SDK helper refuses to turn a Model Context Protocol (MCP) value into a Claude API type, look at the value's content type, its MIME type, and whether it is a resource link. A link should be resolved by the application's MCP client first and converted afterward. How the refusal surfaces depends on the language: Go code receives a returned `UnsupportedValueError`, Java and C# code catches `AnthropicInvalidDataException`, and the other SDKs with client-side MCP helpers, Python among them, throw `UnsupportedMCPValueError`.